**I keep mixing up the argument order. For the credentials `update` call in the Anthropic Python SDK, which ID goes first, `apc_` or `capp_`?**

The credential ID (`apc_`) goes first, positionally, and the Bundle ID (`capp_`) goes in the `bundle_id` keyword. This example rotates a `bearer` credential, the type for an API key or token sent in an HTTP header, that a Claude Tag Bundle holds for an outside service:

```python
import os
import anthropic

client = anthropic.Anthropic()

secret = os.environ["NEW_BILLING_API_KEY"]

credential = client.beta.organization.claude_tag.bundles.credentials.update(
    "apc_01SvpyRQK3nN6eH9uhRA7n1q",
    bundle_id="capp_011CZkZjLP1cWxj5EtMmdgbq",
    auth={
        "type": "bearer",
        "headers": [{"name": "Authorization", "value": f"Bearer {secret}"}],
    },
)

print(credential.id)
```

Write the whole header value, scheme included, and send every header the credential needs. Review its hosts and settings beforehand, because they apply to the new secret. The Claude Tag API is in beta for Claude Enterprise organizations only, and this call needs `write:claude_tag`.